Handing off before a vacation, an engineer must write up a month of speed work on a shipping-label assistant that calls the Claude API. Her first draft is a diary in date order, with the outcome buried on page three.

A latency optimization report follows a fixed section order, with the rest kept flexible:

1. Today's speed
2. Results
3. What was assumed
4. Where the time goes
5. What was tried
6. What's left, and the next step

"What was tried" lists the options looked at and what happened with each, so her abandoned experiment with shorter labels belongs there. A report file suits anything with tables. For a single change, a short before-and-after is enough, and a question needs only a paragraph.